**Our AWS account already has zero data retention for Claude. Can I go ahead and link it to our Anthropic organization today?**

Talk to your Anthropic account team first. Before you link a cloud account (an AWS account, Google Cloud project, or Azure subscription) in the Verification Portal, contact them if any of these is true:

- The account already has zero data retention (ZDR).
- The account has a data retention exemption.
- Your organization offers ZDR to its end customers.

Your account matches the first case. The linking setup itself opens with a step to check for reasons to wait, so you'll meet this question at the very start of the process, before you go further.